**When an organization's policy turns off cloud sessions**

An organization policy that disables cloud sessions also removes the ability to schedule cloud work from the Claude Code CLI. From v2.1.268, the reply names the cause: `Cloud sessions are disabled by your organization's policy`. Earlier versions returned only `Unknown command: /schedule` in that situation. The command affected is `/schedule`, which creates and manages cloud scheduled tasks, a research preview feature, and which lists cloud sessions among its requirements.